**Listing, creating, deploying and remixing Lovable projects**

Creating, deploying and remixing a Lovable project each have a tool named for the action: `create_project`, `deploy_project` and `remix_project`. Getting a project corresponds to `get_project`. Listing comes in three forms, with `list_projects` joined by `list_template_projects` for templates and `list_library_projects` for library projects. These seven project tools are offered by the Lovable MCP Server, the connector that appears as Lovable in the Claude marketplace with an "Add to Claude" option.